`ResourceRetrieveResponse` and `ResourceUpdateResponse` are response types in the Claude API's beta Sessions Resources API. The first is described as "The requested session resource." and the second as "The updated session resource." Each is one of the same three resource types, for a GitHub repository, a file or a memory store:

```
ResourceRetrieveResponse = BetaManagedAgentsGitHubRepositoryResource or BetaManagedAgentsFileResource or BetaManagedAgentsMemoryStoreResource

ResourceUpdateResponse = BetaManagedAgentsGitHubRepositoryResource or BetaManagedAgentsFileResource or BetaManagedAgentsMemoryStoreResource
```